**Code review: failed tool calls and message history in a Rust MCP client**

A teammate adapted the Rust client from the Model Context Protocol (MCP) tutorial "Build an MCP client" (docs version 2026-07-28) and submitted this fragment of the loop that runs the tools Claude requests:

```rust
let tool_result = session.call_tool(params).await?;
// ...build one tool_result block...
messages.push(Message::user(vec![block]));
```

**Comment 1.** The `?` aborts the whole query when the server rejects a call. The reference client treats a rejection as the model's mistake to correct and reports it back to Claude:

```rust
Err(error) => {
    final_text.push(format!("[{name} failed: {error}]"));
    tool_results.push(json!({
        "type": "tool_result",
        "tool_use_id": id,
        "content": format!("Tool call {name} failed: {error}"),
        "is_error": true,
    }));
    continue;
}
```

Skipping the failed call with a bare `continue` would also be wrong. Every `tool_use` block, which is Claude's request to run a tool, needs a `tool_result` block whose `tool_use_id` matches it, whether or not the call worked.

**Comment 2.** For calls that complete, please do not hard-code `is_error`. The MCP result carries its own flag, so forward it with `"is_error": tool_result.is_error.unwrap_or(false)` next to `type`, `tool_use_id` and `content`. A missing flag counts as false.

**Comment 3.** The push sits inside the loop, which creates a user message per tool, and Claude's own turn is never recorded. Collect the results in `tool_results` first. After the loop, append the assistant's blocks unmodified, then one user message with every result, and only then call Claude again:

```rust
messages.push(Message::assistant(content));
messages.push(Message::user(tool_results));
content = self.request_model(&messages).await?;
```